An interface that shows a "consulting" indicator during streaming needs a start signal and an end signal. With the advisor tool (beta) on the Claude API, the start is a `server_tool_use` block with `name: "advisor"`, and the wait begins when that block closes with `content_block_stop`, since the advisor model's run is not streamed. The end is a single `content_block_start` event holding the complete `advisor_tool_result`, with no deltas to collect. Text from the executor model picks up again, and the advisor's token counts arrive in `usage.iterations` on a `message_delta` event.